**Recovering from a dropped or timed-out Claude Code update**

When the Claude Code binary download is cut off or exceeds its deadline, start by repeating `claude update`. Repeated cutoffs caused by a corporate proxy need your network team's help: request that the complete download from `downloads.claude.ai` be allowed through. On a network that requires a proxy, Claude Code needs one more step before you launch the installer or `claude update`, which is setting `HTTPS_PROXY`.